**When does the clock start on a resumption token from a batch?**

*I assumed I get 24 hours from the end of my Claude Message Batch to resume paused requests. Also, what if the token runs out while the follow-up batch is still processing?*

The clock starts earlier than you think. In Resumable Messages (beta, header `resumption-2026-10-08`), a token lives for 24 hours counted from the moment its own response completes, not from when the batch ends. A request that completed early may therefore hold a token that expires soon after the batch finishes. Send tokens back as soon as you have the results.

Your second worry doesn't apply: the token needs to be valid only at the time you create the new batch.